**Fewer breaks, not zero breaks**

Suppose a tutoring app has to limit the homework photos kept in user turns. If it trims just enough to sit at the limit, crossings keep recurring, and each one rewrites history that preserved thinking checks on the Claude API (Claude Fable 5.2, Sonnet 5.5+ and other supporting models). Removing a larger batch leaves room for several more photos before the next removal. The batch should be derived deterministically from the append-only history. Reasoning after the removal point is lost each time regardless. The spare room below the cap is called headroom.